An e-sports league built an agent that compiles match recaps, using an outside statistics server declared on the agent. One afternoon its sessions can no longer use that server, although the agent definition and stored credentials are unchanged.

The agent runs on Claude Managed Agents, where Model Context Protocol (MCP) servers are declared on the agent and each session supplies credentials by referencing a vault. An organization-level setting sits above both. While **Allow access to the MCP connector** is off, Managed Agents sessions can't use MCP servers. The developer should ask an organization admin to look at the **Capabilities** page of the Claude Console. The setting is on by default, and switching it back can take up to an hour to apply. It is available only on the Claude API, Claude Platform on AWS, and Claude Models on Google Cloud (Anthropic managed).